**The member's choice during a Claude Enterprise domain claim**

A Claude Enterprise domain claim, which moves accounts on a company's email domain into its organization, gives each member with a personal Claude account on that domain two options. The member can bring existing conversations and projects into a new account in the organization, or start fresh. The decision has to be made within the 30-day migration window. Anyone who has not chosen by the time it closes gets a fresh account by default. Custom skills and connected apps do not carry over with either option.